`/ip-legal:clearance`, the trademark first-pass skill in Anthropic's claude-for-legal repository, does not conclude on likelihood of confusion. Under "Conclusion on confusion," its memo notes "This skill does not conclude" and uses one of three statements: "Similar marks found; attorney confusion assessment required before adoption," "No similar marks found in the databases searched; full clearance required before adoption," or "Factors cut both ways; attorney judgment required."